**Do I have to wait for the Finance plugin before documenting controls in Claude Cowork?**

*Our admin controls plugins and hasn't made the Finance one available. I assume that blocks me from drafting SOX documentation until they do?*

It doesn't block you. The Finance plugin is optional for drafting SOX controls documentation in Claude Cowork. If your admin manages plugins and this one isn't available yet, skip it and carry on. The prompt that asks Claude for a process narrative, a risk and control matrix (RCM) and a flowchart works without the plugin. What the plugin adds is a set of starter skills, such as `/sox-testing` for sample selections, testing workpapers and control assessments.